**Q: Our ops lead wants to tell the commerce-agents merchant agent "all sizes up 5%" or "take this product down." Can those target the parent product?**

A: One can and one cannot. In Anthropic's commerce-agents merchant agent, price updates and restocks must name a variant, meaning one specific option combination such as a single size. When either write names the family id (the parent record with options), the executor holds it and points at the variant ids instead. "All sizes up 5%" therefore becomes one item per variant, and restocks are held the same way.

Pause and activate are looser: they may name either a family or a variant. On a family id, a pause takes every variant off sale, and an activation puts every variant back on.